**List Eligibility Lists (Claude API beta)**

List Eligibility Lists is a Claude API beta endpoint that returns the versions of one eligibility list, namely the list that `policy` names, with the newest version first. Access is restricted: only platforms that Anthropic has approved for this can call it. Sending `limit=1` and comparing the returned `id` shows whether the newest version has changed from the one that the caller holds.

```
GET /v1/user_profiles/eligibility_lists
```